Users of Claude Desktop on Claude for Government can keep receiving interactive pages written by Claude, known as artifacts, even where file analysis has been switched off for Chat. The reason is where the pages appear: the application shows them on the user's device and not inside the sandbox virtual machine. The setting in question is **Advanced file analysis in Chat**, and artifacts remain available when it is off.